Sofia, a network administrator, is tidying the domain entries in her organization's Claude setup for Slack. Most of her scripted changes go through, but one entry rejects the request, and she wants to know whether her credentials or the entry itself is the cause.

The response settles it. She is calling the beta Claude Tag organization API, in which a Bundle holds domain entries called Bundle Domains. The error code `domain_read_only`, sent with HTTP status 400, means the Bundle Domain is read-only. The `details` value is a `BetaDomainReadOnlyErrorDetails` object with the single field `error_code: "domain_read_only"`.

An API key that lacked the `write:claude_tag` scope needed for a change would produce `api_key_scope_missing` with HTTP status 403 instead. Because Sofia received `domain_read_only`, the refusal comes from the state of that Bundle Domain.